Marisol sells handmade ceramics through an online shop built on Shopify. Visitors arrive every day, but too few of them buy. She has a long list of things she could change and no clear idea which one matters most.

A plugin in the Claude marketplace, Shopify Sales & CRO Skills - Automations.app, addresses this question. CRO stands for conversion rate optimization, the work of raising the share of visitors who complete a purchase or signup. The plugin audits a Shopify store URL to find where shoppers drop off and what to fix first, so the starting input is the address of the store itself.

Marisol can add the plugin through the "Add to Claude" button on its marketplace listing and then supply her store's URL for the audit. The listing notes that results may recommend a free signup for Poptin's own service or mention its paid plans.